**Giving one agent its own equipment and limits**

Ingrid defines a code-reviewer agent for her team. It should have its own skills and MCP servers, be barred from certain tools, and stop after a limited number of turns. So far she has written these wishes into its prompt. In the Claude Agent SDK for Python they belong in `AgentDefinition`, the type that describes an agent.

The relevant fields arrived in two releases. Version 0.1.49 added `skills`, `memory` and `mcpServers`. Version 0.1.51 added `disallowedTools`, `maxTurns` and `initialPrompt`. The multi-word names are written in camelCase, so Ingrid types `maxTurns` and `mcpServers` exactly as shown.

She moves the skill list to `skills`, the servers to `mcpServers`, the barred tools to `disallowedTools` and the turn limit to `maxTurns`. Because her definition draws on both groups, she pins the SDK to 0.1.51 or later.